Create Service Account Workspace Member, a beta Claude API endpoint, can be called with curl as shown below. The request adds service account `svac_01SDCCSbTxrXDpWc1phhtcfK` to the workspace in `$WORKSPACE_ID` as `workspace_admin`. Despite its name, `$ANTHROPIC_API_KEY` must hold an OAuth access token with the `org:admin` scope here, because Admin API keys are not accepted.

```bash
curl https://api.anthropic.com/v1/organizations/workspaces/$WORKSPACE_ID/service_accounts \
    -H 'Content-Type: application/json' \
    -H 'anthropic-version: 2026-10-21' \
    -H "Authorization: Bearer $ANTHROPIC_API_KEY" \
    -d '{
          "service_account_id": "svac_01SDCCSbTxrXDpWc1phhtcfK",
          "workspace_role": "workspace_admin"
        }'
```